**Poller arguments for draining the work queue from a webhook (Claude Managed Agents, Python SDK)**

*Webhook received. What call pulls the queued work?*

Iterate over `client.beta.environments.work.poller()` with `async for`, using an `anthropic.AsyncAnthropic` client. Anthropic's sample handler for self-hosted workers (beta) passes the environment ID and key, then `block_ms=None`, `reclaim_older_than_ms=2000`, `drain=True` and `auto_stop=False`:

```python
async for work in client.beta.environments.work.poller(
    environment_id=environment_id,
    environment_key=environment_key,
    block_ms=None,
    reclaim_older_than_ms=2000,
    drain=True,
    auto_stop=False,
):
    await client.beta.environments.work.worker(workdir="/workspace").handle_item(
        work_id=work.id,
        environment_id=environment_id,
        session_id=work.data.id,
        environment_key=environment_key,
        work_secret=work.secret,
    )
```

Each `work` value is a claimed work item, and the loop body hands it to `handle_item()` to run. The handler starts this loop when a `session.status_run_started` event arrives. The ID and key come from `ANTHROPIC_ENVIRONMENT_ID` and `ANTHROPIC_ENVIRONMENT_KEY`.